**Detecting a failed Claude Code run in a script**

A script that watches only stderr can miss a failure in a non-interactive Claude Code run, because some problems inside the run, such as missing authentication, arrive on stdout as the run's result. Stderr is where an invalid flag is reported, ahead of the run starting. The signal to check is the exit code of `claude -p`, which is non-zero for a failed run and 0 for a successful one.